Upgrading the manager agent twice did almost nothing for a farm-irrigation controller's code sweep, which still misses defects. The developer has been adjusting the wrong seat.

In multiagent orchestration on Claude Managed Agents, an orchestrator hands parts of the work to subagents. Anthropic's defect-search benchmark tried three orchestrators at `high` effort over two subagent models at default effort. The figures are mean F1 and mean cost per run.

| Orchestrator | Claude Sonnet 5.5 subagents | Claude Haiku 5.5 subagents |
| --- | --- | --- |
| Claude Opus 5.5 | 0.831, $139 USD | 0.677, $47 USD |
| Claude Fable 5.1 | 0.825, $172 USD | 0.687, $88 USD |
| Claude Fable 5.2 (pre-release) | 0.833, $165 USD | 0.716, $85 USD |

Scores change far more across a row than down a column. For higher defect-finding scores, the developer should move the predefined subagent to Claude Sonnet 5.5 and accept the larger bill.